**New to this. I assume I start /eval-builder from the top-level folder of my repo in Claude Code. Is that right?**

That is right. To start, run the command in Claude Code at your repository root:

```
/eval-builder
```

From there, `/eval-builder` helps you build a test set from old pull requests that introduced bugs you later fixed. It uses that set to evaluate `/code-review`, the Claude Code review command, and reports which of those bugs the review would have caught. Anthropic announced `/eval-builder` on December 14, 2026, in beta for eligible Claude subscriptions.